**Where in the Console do I give a workload admin scope?**

*First time here. I want my infrastructure repo's GitHub Actions workflow to manage our Claude federation config, but I can't find where to set the admin permission.*

Open the Workload identity page of the Claude Console at `platform.claude.com/keys/workload-identity` and select **Connect workload**. Create one Workload Identity Federation rule for your workflow. The setting you're missing sits under **Advanced rule options**, where you set the rule's OAuth scope to `org:admin`.

Such a rule must target an admin service account, and the wizard handles that. It either creates a new service account with the Admin organization role or asks you to pick an existing admin service account. Match the rule to one exact workload identity rather than a broad pattern.